**A new list of allowed organizations needs a Claude Desktop restart**

An administrator on a Team or Enterprise plan who adds an organization UUID to Claude Desktop's login policy has one step left after deploying it. The app loads that setting at launch, so Claude Desktop must be quit and opened again for the new value to be read. The setting in question is the policy key `forceLoginOrgUUID`, which makes login fail for accounts outside the listed organizations.